Anthropic has limited one startup's organization to billing customers. The startup writes lot descriptions for auction houses, and it has two kinds of clients: houses that were set up months ago with records on Claude Platform, and houses signing up this week. The developer wants every house to be chargeable for its own usage.

Under that limit, Linked billing (part of the Claude Platform OAuth beta) needs one more field on each user profile, the record in your organization that represents a customer:

```json
"access_type": "passthrough"
```

A profile without it can't be billed. For this week's auction houses, send the field in the create request together with the name and your `reference_id`. For the older houses, keep the profiles that exist and update their `access_type`. The requirement applies when Anthropic has limited your organization in this way. Parameters can change during the beta.